**The `max_tokens` automatic retry in Claude Code 2.1.326 to 2.1.330**

The automatic `max_tokens` retry in Claude Code retries a request when `max_tokens` exceeds a model's or gateway's limit. Version 2.1.326 introduced it as a retry at the limit named in the error. Version 2.1.329 (November 19, 2026) removed it and advised setting `CLAUDE_CODE_MAX_OUTPUT_TOKENS` to the model's limit when working behind a gateway whose model takes fewer output tokens. One day later, version 2.1.330 (November 20, 2026) reverted the removal, which brought the retry back. The command `claude --version` shows which release is installed.